`claude-haiku-5-5` is the value to set in `model` when counting prompt tokens for a migration from Claude Haiku 4.5 to Claude Haiku 5.5. Older counts should not be reused, because the Claude Haiku 5.5 tokenizer produces more tokens for the same text. As a result, `usage` fields and token counting results rise, a fixed number of tokens holds less text, and a `max_tokens` limit tuned for Claude Haiku 4.5 might truncate equivalent output. Cost estimates need recomputing from Claude Haiku 5.5's counts and prices, which are higher for long prompts.